**Q: Our data export covers everything in Claude, so the new-style projects will be in there too, correct?**

Not yet. Data exports don't currently include the new version of Claude projects, the public beta on Team and Enterprise plans in which Claude splits a request into parallel threads. An export of your organization's data will therefore leave out projects on the new version. This is worth weighing before the feature goes on. On Enterprise plans, Projects stays off during beta until someone with owner-level access enables it. In eligible Team organizations, it starts turning on by default December 9, 2026, unless an Owner or Primary Owner clicks "Keep disabled" before then.